`input_schema` is the JSON Schema that a Claude API tool with `strict: true` (strict tool use) enforces on Claude's arguments. Four of its elements must not contain protected health information (PHI): property names, `enum` values, `const` values and `pattern` regular expressions. This Python excerpt from a flight search schema shows two of those places, the property names `destination` and `passengers` and the `enum` list, holding only generic content:

```python
"properties": {
    "destination": {"type": "string"},
    "passengers": {
        "type": "integer",
        "enum": [1, 2, 3, 4, 5, 6, 7, 8, 9, 10],
    },
},
```